Last spring, a nonprofit's communications officer fixed his campaign spending in January and never revisited it. He forgot to count the designer's fees, and he had nothing left when a chance to sponsor a local festival came up. He wants this year to go differently.

Three of the budget optimization principles in the `campaign-plan` skill of Anthropic's marketing plugin (anthropics/knowledge-work-plugins) match his three problems. The skill says to shift budget monthly based on performance data, adding "do not set and forget". It says to account for production costs, not just media spend, so the cost of making the material belongs in the plan beside the cost of placing it. And it says to include a 10-15% contingency, a reserve for unexpected opportunities or overruns. On a $20,000 campaign, that contingency is $2,000 to $3,000.